While logging traffic between copies of his booking widget in Claude, Tunde sees a freshly loaded copy answer its siblings before it knows its own ordering value, sending `undefined` where a number belongs.

His widget is an MCP App that runs the supersession election over a `BroadcastChannel`, where each copy shares a server-minted key so older copies can step aside. The remedy is to ignore inbound messages until the widget's own key is finalized. The handler also discards empty messages and any message bearing its own `instanceId`:

```ts
channel.onmessage = (ev) => {
  const msg = ev.data;
  if (!msg || msg.instanceId === instanceId) return;
  if (!keyFinalized) return;
  if (msg.type === "hello") {
    channel.postMessage({ type: "born", instanceId, orderKey, seq });
  }
  peers.set(msg.instanceId, msg);
  recompute();
};
```

`keyFinalized` becomes `true` once the `toolresult` event has delivered the key, so replies always carry a defined `orderKey`.